Two things have to be in place before a developer can call the Mythos 5 model through the Claude API. The first is verification, since the developer's organization must have passed one of Anthropic's verification programs. The second is the exact identifier, written in lowercase with hyphens. For Claude Mythos 5 that identifier is `claude-mythos-5`, and knowing it is of no use to an organization that has not been verified.